**Q: I'm writing alerting for the Claude API's web search tool. What failure codes can show up, and what does each mean?**

Six values can appear in `error_code`, inside a `web_search_tool_result_error` object that is returned in an HTTP 200 response:

| Code | Meaning |
|---|---|
| `too_many_requests` | The rate limit was exceeded. |
| `invalid_tool_input` | The search query parameter is invalid. |
| `max_uses_exceeded` | The maximum number of web search uses was exceeded. |
| `query_too_long` | The query is over the maximum length. |
| `request_too_large` | The search request is too large. |
| `unavailable` | An internal error occurred. |

The two size codes are easy to confuse. `query_too_long` concerns the query itself, whereas `request_too_large` typically comes from a long domain filter list, so check `allowed_domains` or `blocked_domains` first.